Engineers at a robotics lab connect Claude Desktop to Linux build machines over SSH, and the administrator wants the app to use programs that are already installed there. The managed configuration key for this is `sshHostProgramsPreinstalled`, a Beta boolean (JSON path `codeSurface.sshHostProgramsPreinstalled`) that uses preinstalled programs on SSH hosts. It entered the configuration reference with v18.19841.1 (2026-12-01), although some earlier versions already read it.

The administrator has to deliver it through device management, the only place it is read from. A value in a local configuration file, or one served by a bootstrap server or the Admin Console, is ignored. Each host must be filled for each release before devices update to that release, or those devices cannot connect to the host. For the lab's Windows laptops there is one more effect: placed in Windows machine policy, this key hides all per-user policy.